Two Claude Platform reports can both group by project and still face different limits. One pairs `claude_project_id` with `token_type` and keeps the limits for no extra dimension. The other pairs it with `model`, so it can cover only 3 days (with `time_bucket_width` unset or `1d`, and at most 5 project tags) and can't use `1h` or `1m` buckets. The Usage and Cost Analytics API, in its beta `analytics-usage-cost-2026-08-24`, calls the deciding factor "another dimension": any `group_by[]` entry except `claude_project_id`, a project tag, `cost_type` or `token_type`.